**My company reaches Claude through a cloud platform rather than directly. I figured I'd still grab a key from the Claude Console first, like everyone else. Is that the right starting point?**

It isn't for your setup. The Claude Console procedure, where you sign in at platform.claude.com, open the API keys page and click **Create key**, produces a Developer API key, and those steps are for the Claude API. Developers who use Claude through a cloud platform follow that platform's own authentication steps instead. First confirm which route your application takes. A direct call to the Claude API can use the Console steps, while access through the cloud platform uses its authentication process.